Removing a Skill that still had versions used to be refused by the beta Skills service in the Anthropic Go SDK. Release 1.68.0, published on 2026-08-27, lifted that refusal, so that one call removed the Skill and every one of its versions. The call is `client.Beta.Skills.Delete()`, and in the same release its result became `BetaDeletedSkill`, taking the place of `BetaSkillDeleteResponse`. Code that counted on the refusal to keep existing versions lost that check in 1.68.0.